**Self-test: properties that vary from one Claude model to another**

Each question concerns a value that cannot be carried from one Claude model to the next.

**Q1. What share of the base input price does a prompt cache read cost?**
There are three tiers. Claude Fable 5.1, Claude Fable 5.2, Claude Mythos 5.1, and Claude Mythos 5.2 charge 2.5%. Claude Opus 5.5, Claude Opus 5.6, Claude Sonnet 5.5, and Claude Sonnet 5.6 charge 5%. Other models charge 10%.

**Q2. A request to Claude Sonnet 5.6 on the Claude API leaves effort unset. Which level applies?**
It runs at `medium`. Effort is the parameter that steers adaptive thinking, the mode in which the model decides how much to think. Claude Opus 5.6 and Claude Haiku 5.5 share the `medium` default.

**Q3. Do Claude Opus 5.6, Claude Sonnet 5.6, and Claude Haiku 5.5 have the same thinking entry?**
They do not. All three have adaptive thinking, but only Claude Opus 5.6 and Claude Sonnet 5.6 carry the "always on" label.

**Q4. Which model knows more recent events: Claude Fable 5.2 or Claude Opus 5.6?**
Claude Opus 5.6 does. The reliable knowledge cutoff is the date through which a model's knowledge is most extensive and reliable. It is October 2026 for Claude Opus 5.6 and Claude Sonnet 5.6, both cheaper than Claude Fable 5.2. For Claude Fable 5.2 it is June 2026, which is its training data cutoff as well.

**Q5. How many words fit in 1M tokens?**
The answer depends on the tokenizer, which splits text into tokens. The current one arrived with Claude Opus 4.7 and fits roughly 555k words, or 2.5M Unicode characters. Models before Claude Opus 4.7 fit about 750k words.